Suppose an application on Claude Platform on AWS still requests Claude Opus 4.5 (`claude-opus-4-5`), which is deprecated, and the team wants to move to a newer model without making the code changes by hand. Claude Code can do the migration. The team asks for it with the `/claude-api` command plus a short description of the target, as in `/claude-api migrate this project to the latest Claude Opus model`.